The design drift review prompt for Claude Cowork asks Claude to check screens and pull requests against a design system, and it works for four reasons. Its checklist is explicit: tokens, components, spacing and interaction. It requests a severity on each finding, so triage knows what to fix this sprint. It says what to leave out ("Skip anything that already matches"), so the report holds only work and no noise. The reference files sit in the working folder, so tokens and inventory are read, not remembered.